The cim-builder skill in Anthropic's Investment Banking plugin describes a Confidential Information Memorandum (CIM) as a sales document. Its advice is to "lead with strengths, but don't hide material issues", and the reason it gives is that buyers will find those issues in diligence. The skill adds that financial normalization and pro forma adjustments should be clearly labeled and explained.